**My habit is to tack `--force` onto slow pod deletes. Fine for a self-hosted Claude Managed Agents sandbox pod?**

No. `--force` hides the pod and doesn't stop it. Use the plain delete, where `POD` and `SANDBOX` hold the session's pod and sandbox names:

```bash
kubectl -n cma delete pod "${POD:-${SANDBOX:?}}" --grace-period=1
```

`kubectl` prints `deleted` early, so the old pod can run until the command returns, and a replacement pod can start. If the command hangs after `deleted`, press Ctrl+C; the delete remains in effect. Then pick up the `Terminating`-pod procedure at the step that kills the pod's processes:

```bash
kubectl -n cma exec "${POD:-$SANDBOX}" -c worker -- \
  /bin/sh -c 'kill -KILL -1'
```

From there, check the pod, force-stop the session's work item (its queue entry), decide whether to power off the node, and revoke and replace credentials.